**Worked example: sorting the HighQ plugin's content tools**

Suppose a legal team keeps a contract register and a set of client documentation in HighQ, and a lawyer wants to know which tools of the HighQ plugin for Claude relate to that material. Both are among the plugin's listed examples of retrievable data, together with a matter tracker and a due diligence review. The plugin draws such data from three places in HighQ: files, folders and iSheets.

The first step is to ask which of those places holds the material. If the client documentation is stored as files in folders, the relevant tool names are `list_folders`, `list_files`, `get_file_metadata` and `get_file_text`.

If the contract register is kept in an iSheet, the lawyer looks instead to the six tools with "isheet" in their names:

- `list_isheets`
- `list_isheets_with_configuration`
- `list_isheet_columns`
- `list_isheet_views`
- `list_isheet_audit_events`
- `search_isheet_items`

When the lawyer needs to search, two tools are candidates. One is `search_isheet_items` from the group above, and the other is `search_content`. A further tool, `list_favourites`, uses the British spelling of the word.

Counting up, the example has touched four file and folder tools, six iSheet tools, `search_content` and `list_favourites`. That makes twelve of the 18 tools that the HighQ plugin lists.